**Which permission mode applies to `@claude` mentions**

Replies to `@claude` mentions in the anthropics/claude-code repository run in auto permission mode, even though the Claude Code action sets `--permission-mode acceptEdits` for mentions. Argument order explains the result. The workflow passes `--permission-mode auto` in its `claude_args`, and that later argument takes the place of the one set by the action. The repository's `CLAUDE.md` documents this override for the workflow that handles the mentions, which is named `claude.yml`.